**Staging, production and shared metadata**

A connector developer running staging and production MCP servers at separate URLs gets separate cached OAuth metadata for each, since Claude treats distinct URLs independently. Within one URL the opposite holds: every Claude user reads the same cached copy, and a developer rolling out a change has no individual user expirations to wait on. Both effects follow from the design of Claude's discovery cache, which keeps a single shared entry for each server URL.